Sending requests to Claude from a program and running an organization on Claude Platform map to two kinds of API key. Organization management belongs to the Admin API key. Calls to Claude from code can use a secret that you place in the `ANTHROPIC_API_KEY` environment variable, where the SDK and the CLI both read it automatically. That secret is called a Developer API key, and it is created in the Claude Console.